Hard-coded at the top of an orchestra's scheduling script is the ID of the Slack channel where Claude helps the tour staff. It worked for months, and now requests that use it return `404`.

Channel and workspace IDs in the Claude Tag API (beta, available to Claude Enterprise organizations only) can stop working. The channel or workspace was either removed or got another ID. The remedy is to look up the current one: find a workspace in the list of your workspaces, or find a channel by Slack's own IDs.

Before overwriting the constant, the developer should see whether listing workspaces succeeds. If that request also fails, the stored ID might still be valid and the trouble lies elsewhere, for example in a missing `anthropic-beta: experimental-claude-tag-2026-10-21` header. In that case the developer keeps the ID and fixes the other error first.